**No refresh token for Claude Code's gateway browser sign-in**

When Claude Code signs in to a gateway or Amazon Bedrock proxy through the browser rather than the Entra broker, an administrator can keep a refresh token from being stored. The cost is that developers must sign in again whenever the token expires. On the **Connection** page, enter a **Scopes** value that leaves out `offline_access`, keeping in mind that Claude Desktop uses this field too. Connections where **Bearer token** is **Access token** need one more change: switch off **Append offline_access**.